`OutputConfig.Effort` is the setting in the Anthropic C# SDK that controls thinking depth on Claude Opus 5.6, Claude Sonnet 5.6 and Claude Opus 5.5. Thinking is always on for those models and a thinking budget returns a 400, so effort is the control to use. When a request does not set it, these three models use `medium`. Claude Opus 5 differs, with a default of `high`.